Every afternoon Ingrid, who manages a museum's online catalog, rereads the object records her agent produced and sends back the ones with missing dates or malformed entries. She has become the agent's proofreader.

A validation loop in her Agent Skill moves that checking to the agent. An Agent Skill is a set of task instructions kept in `SKILL.md`, and a validation loop is a pattern in which those instructions tell the agent to validate its own work before moving on. The loop has four parts: do the work, run a validator, fix any issues, and repeat until validation passes.

The validator can be a script, a reference checklist, or a self-check. Ingrid has no script, so she lists what a complete record contains and instructs the agent to test each record against that list, repair it, and test again until it passes.